Telling a Claude Code session from a Cowork session in the Claude Compliance API's local session list comes down to one string. Claude Code is reported as `claude_code`, and Cowork in Claude Desktop on the user's machine as `cowork`. Claude Science shows up as `claude_science`, and the Claude in Chrome extension's built-in chat as `claude_in_chrome`; these are some of the values, not all. The field holding the string is `product_surface`, and it is `null` if no surface was recorded. The set grows as coverage expands, so unfamiliar strings should be handled as opaque.